Sending the header `Metadata: true` and `api-version=2018-02-01` to `http://169.254.169.254/metadata/identity/oauth2/token` is how a Claude API client on an Azure VM gets its Microsoft Entra JSON Web Token (JWT) for federation with Anthropic. VM Scale Sets use the same address, header and version. A managed identity must be attached first, because the platform exposes the token endpoint once that is done. The service behind this address is the Azure Instance Metadata Service (IMDS), which App Service, Functions and Container Apps cannot reach.